Which add-ons got the heaviest workout last Tuesday? An engineering manager at a bike-share company wants a short ranked list for a team meeting, and has so far been guessing from hallway conversations.

Two fields in the Claude API's beta Get Plugin Usage response cover it. `plugin_name` is the plugin's name, and `invocation_count` is the number of times the plugin was invoked on the requested day. Naming that metric in `order_by` produces a ranking, descending by default. The key must have the `read:analytics` scope.

```bash
curl "https://api.anthropic.com/v1/organizations/analytics/plugins?date=2026-06-09&order_by=invocation_count&limit=10" \
    -H 'anthropic-version: 2026-10-21' \
    -H "Authorization: Bearer $ANTHROPIC_API_KEY"
```

Two names deserve care. `third-party` is an aggregate bucket for plugin activity reported without a plugin name, and `anthropic-skills` is usually not a plugin that members installed.